`"full"` and `"excluded"` are values of the web fetch tool's `response_inclusion` parameter (`web_fetch_20260318` or later), with `"full"` as the default. Choosing `"excluded"` changes what the Claude API sends back: nested fetch blocks consumed by a completed code execution call in the same response disappear. It leaves token usage where it was. Claude works from the output of the code and not from those nested blocks, so omitting them saves no tokens.